**One database for an agent's retrieval, graph data and records**

An agent built on Claude Managed Agents can retrieve from a database, use it as a graph store and keep its records there, all in one MongoDB Atlas cluster. In a fraud-review workflow with a human in the loop, decisions and an append-only audit trail land in that cluster too. The setup, along with three credential-safe connection methods, is demonstrated in the Claude Cookbook's June 2026 recipe "Fraud Review Agent with MongoDB Atlas and Claude Managed Agents".